A finance analyst wants a monthly spreadsheet of what the company spends on calls, texts and faxes through Zoom Phone, plus a log of operations. The developer helping her needs the right permissions for each report.

`granular-scopes.md`, the reference of granular OAuth scopes (per-endpoint permission strings) in the Zoom plugin for Claude, gives each of the four Reports endpoints its own read scope. "Get call charges usage report" uses `phone:read:call_charges`, "Get SMS/MMS charges usage report" uses `phone:read:sms_charges`, "Get fax charges usage report" uses `phone:read:fax_charges`, and "Get operation logs report" uses `phone:read:operation_logs`. All four are listed only with an `:admin` or `:master` suffix. With `:admin`, the set is:

```
phone:read:call_charges:admin
phone:read:sms_charges:admin
phone:read:fax_charges:admin
phone:read:operation_logs:admin
```

Swapping each ending for `:master` gives the other listed form.